# Review thread: a helper that forwards caller options to Claude

**Context.** A Python web backend uses the Anthropic Python SDK. A new helper accepts a dictionary from an end user's HTTP request and passes it along.

```python
def ask(prompt, user_options):
    return client.messages.create(
        model="claude-opus-5-6",
        max_tokens=1024,
        messages=[{"role": "user", "content": prompt}],
        extra_body=user_options,
    )
```

**Reviewer:** Blocking. `extra_body`, along with `extra_query` and `extra_headers`, exists to send extra or undocumented parameters, and anything in it replaces a documented parameter of the same name. A user who submits a `max_tokens` or `model` key would override the values we set. These options are only for trusted input data, and `user_options` is not trusted.

**Author:** Removed. Some of those options were documented parameters anyway.

**Reviewer:** Then pass them as normal arguments. Nested request parameters are `TypedDict`s and responses are Pydantic models, so the editor offers completion and docs for both. In VS Code, setting `python.analysis.typeCheckingMode` to `basic` shows type errors and catches bugs sooner.

**Author:** A second question. I need to reach an endpoint that the SDK has no typed method for. Should I add a separate HTTP library?

**Reviewer:** The client can do it. The SDK is typed for the documented API, but `client.get`, `client.post`, and the other HTTP verbs reach undocumented endpoints, and client options such as retries still apply:

```python
import httpx2

response = client.post(
    "/foo",  # placeholder path
    cast_to=httpx2.Response,
    body={"my_param": True},
)
print(response.json())
```